An HR manager who isn't a lawyer plans to use Anthropic's corporate-legal plugin while preparing to let an employee go. She asks what will happen when the work reaches the point of acting.

For non-lawyer users, the plugin's cold-start-interview skill has Claude say during setup that it will pause before steps with legal consequences. The steps it names are signing a contract, terminating someone, sending a demand, filing something, clearing a launch and responding to a regulator. A termination is on that list.

At such a step, Claude says, it will ask whether the user has reviewed the matter with an attorney, and it will put together a short brief so that the conversation with the attorney is fast. This applies both to non-lawyers who have an attorney to consult and to those without regular attorney access.